**Finance wants chargeback per claude.ai project. Who can actually use project breakdowns in the Usage and Cost Analytics API?**

Only Claude Enterprise organizations with access to project tags can. For everyone else, this beta API returns a `400` error when a request groups or filters by `claude_project_id` or by project tags. That covers Claude Console organizations as well as Claude Enterprise organizations that lack access to project tags. Being on Claude Enterprise isn't enough by itself.

Two further points affect a chargeback job. Keys that belong to a parent organization follow separate rules for these dimensions. And if you include chat and session tags in a report, the rules for project tags apply to that request too.